While writing an on-call guide for a print shop's order-proofing system, a developer wants to know which error to expect if someone overlooks a model's end date. The system is built on Claude Managed Agents, which is in beta, and there most retired-model failures arrive as HTTP 400 errors.

Creating a session returns 400 when the agent version's model is retired, and also when its advisor model is retired. The advisor is a second model that the agent consults. Creating a session returns 400 as well when the agent lists another agent that uses a retired model. Finally, any request that sets a retired model on an agent or in a session override gets a 400.

Her guide notes two exceptions. An existing session reports a `session.error` event of type `model_request_failed_error` on each new turn, and a scheduled deployment fails its next run and stops starting sessions.